**Q: What will `/hookify` ask me once it has found some behaviors?**

The hookify plugin's `/hookify` command tells Claude to present its findings with the AskUserQuestion tool, in three questions.

The first asks which behaviors to turn into rules. It is a multi-select headed "Create Rules" with at most 4 options, each carrying a short label such as "Block rm -rf" and a description of why the behavior is problematic.

The second is asked for each selected behavior: "Should this block the operation or just warn?" The choices are "Just warn" and "Block operation".

The third is "What patterns should trigger this rule?" It shows the detected patterns, and you can refine them or add more.